A technical discussion can be turned into an implementation plan whose diagrams are embedded directly in the document, according to a plugin listing in the Claude marketplace on claude.com. The same listing offers two more uses: mapping a team's processes and running a brainstorm with sticky notes. These three use cases are given for the Whimsical plugin for Claude.